**I'm new to Zoom's OAuth scopes and came across `chat_event:write:admin`. The name sounds broad. What does it actually let my app call?**

It covers a single API: Star or unstar a channel or contact user. An OAuth scope is a named permission that an app is granted, and each of Zoom's classic scopes comes with a list of associated APIs. The classic scopes reference in the oauth skill of the Zoom plugin for Claude (`classic-scopes.md` in the anthropics/knowledge-work-plugins repository) describes `chat_event:write:admin` as "Manage account's chat event info" and lists only the star or unstar API under it. The related scope `chat_event:write`, described as "Manage your chat event info", lists that same API.